**Q: New Claude models come out. How does Brex keep up without a pile of infrastructure work each time?**

Brex relies on Amazon Bedrock for that, according to Brex software engineer Jin Shao in Anthropic's customer case study. Shao said the streamlined deployment and monitoring capabilities in Amazon Bedrock have accelerated Brex's development process. In Shao's words, "We can rapidly test new Claude models as they're released and scale our implementation without managing separate infrastructure." Shao added that this lets the team focus on building innovative experiences for Brex's customers rather than on managing complex systems.